Linux machines can get rust-analyzer from the system package manager, and the command depends on the distribution. Arch Linux uses pacman:

```bash
sudo pacman -S rust-analyzer
```

Ubuntu and Debian use apt:

```bash
sudo apt install rust-analyzer
```

The two commands are listed under "Via package manager (Linux)" in the README of rust-analyzer-lsp, the Claude Code plugin in Anthropic's GitHub repository anthropics/claude-plugins-official that provides Rust code intelligence and analysis.